**Q: Claude Platform beta Bedrock API: how do I archive an agent, and how do I see its versions?**

Each operation has its own sub-path under the agent's URL. To archive an agent in the beta Bedrock API, send a `POST` to the `archive` sub-path. To list the agent's versions, send a `GET` to the `versions` sub-path.

```
POST /anthropic/v1/agents/{agent_id}/archive
GET  /anthropic/v1/agents/{agent_id}/versions
```

The reference names these operations Archive Agent and List Agent Versions. In both paths, `{agent_id}` stands for the agent you are acting on. Note the different methods: archiving uses `POST`, and listing versions uses `GET`.